**Can any organization with access to the User Profiles API browse the versions of an eligibility list? I figured it was open like listing profiles.**

It is not open to everyone. Only platforms that Anthropic has approved for this can call the List Eligibility Lists endpoint in the Claude API's beta User Profiles API:

```http
GET /v1/user_profiles/eligibility_lists
```

For an approved platform, the endpoint lists the versions of one eligibility list, the one that the `policy` parameter names, and it returns them newest first. The same approval condition applies to the two related endpoints, Get Eligibility List, which reads a single version, and Download Eligibility List, which downloads a version's file.